A developer at a meal-kit company is about to rewrite the prompt behind the Claude feature that suggests ingredient swaps. He already knows which part of the app he wants measured and would like to say so up front.

The claude-api skill has a command for this, `/claude-api build-eval`, which runs an interview and produces a runnable eval: input examples, a way to run the app on each, and a way to grade each output. Its first question is which use-case or feature to measure, and an argument passed to the command is taken as the answer:

```
/claude-api build-eval ingredient substitution suggestions
```

The skill then confirms that answer with him instead of asking from scratch. The argument should name a single flow, since each eval covers one.